**How small can `budget_tokens` be?**

*I only want a little thinking for simple questions, so I tried a budget of 500 with extended thinking on the Claude API. It got rejected. What's the floor?*

The smallest budget that extended thinking accepts is 1,024 tokens. Anything lower, your 500 included, returns a 400 `invalid_request_error` with this message:

```text
thinking.enabled.budget_tokens: Input should be greater than or equal to 1024
```

Set `budget_tokens` to 1,024 or a higher number; exactly 1,024 is valid. After raising it, look at `max_tokens` as well. Unless interleaved thinking is in effect, `max_tokens` has to be greater than the budget, or you'll hit a different 400 error.